Before approving a prompt change, the owner of an employee-onboarding automation wants to know what it will do. The Claude Fable 5.2 agent's wrap-up messages are thick blocks of long, semicolon-chained sentences, and they sometimes omit the new hire's start date.

The proposed change is Anthropic's suggested "Communicating clearly" system prompt section. It asks for self-contained messages in plain words, with key points first, short sentences, and concision that keeps key context. In Anthropic's testing on agentic tasks, that text made Claude Fable 5.2's final reports less dense and cut the number of semicolons. On workflow automation tasks, it also shortened sentences.

Depending on the use case, developers might add instructions about length or ask the model to include specific details. Here the owner can add a line that requests the start date in every report.